**`signIn` in the TypeScript upload server**

`signIn` is Express middleware that the developer writes for Anthropic's TypeScript sample of an MCP server that receives files from Claude through the experimental extension `io.modelcontextprotocol/files`. It responds with a `401` that names the server's discovery metadata when a request's token is missing, invalid, expired, or issued for another server. When the token is valid, it sets `req.auth`, and server code reads that value as `ctx.http?.authInfo`. It is mounted on the MCP path:

```ts
app.use("/mcp", signIn);
```